**Q:** I'm threat-modeling Claude Code's Bash sandbox. Could a sandboxed command cause something to execute outside the sandbox later on, by way of the repository?

**A:** Yes, through git data. A sandboxed command, meaning a shell command whose file writes and network hosts the operating system limits, can write to parts of your repository's `.git` folder. If it plants malicious files there, git may write files or run programs outside the sandbox the next time you, Claude Code, or CI runs git.

Two options lower this risk. One is to use auto mode, the `auto` permission mode, together with the regular permissions sandbox mode. The other is to block writes to the `.git` folder, which makes git commands that write, such as `git commit`, fail inside the sandbox.